A furniture maker's assembly-help chatbot calls Claude Opus 4.6 on Amazon Bedrock's `bedrock-runtime` endpoint. A pull request proposes changing its model ID from `global.anthropic.claude-opus-4-6-v1` to `us.anthropic.claude-opus-4-6-v1`, with the note "we're a US company, so this seems tidier." The reviewer wants to know what the edit really does.

It moves the chatbot from a global endpoint to a regional endpoint, also called CRIS. Regional endpoints route traffic through specific geographic regions, and they are required when an application has data residency and compliance requirements. They also cost more: on Claude 4.5 and later models outside AWS GovCloud, they carry a 10 percent pricing premium over global endpoints. Claude Opus 4.6 falls in that range. Since tidiness is the only reason given, the reviewer can keep the global endpoint, which is the recommended option and has no premium.